The Pyvar Operational Risk plugin on the Claude marketplace includes a single component, a skill named `pyvar-operational-risk`. Its listing describes the skill's job as running pyvar's 44 operational-risk functions, and it states where they execute: on the live pyvar.com API. The skill is the only entry shown under the heading "What's included" on the plugin's page, and the count of 44 matches the number of functions given in the plugin's own summary line.